**Exclusion rules for `sweep.jsonl` in the Claude Cookbooks**

`sweep.jsonl`, the prompt-caching-on data file in the Claude Cookbooks' `latency_optimization/results` folder, has two rules under which a task attempt was left out. A cold cache on the first request removed 67 attempts. A request that was tried again removed another 7. Together these 74 exclusions explain the gap between the 15,246 attempts run and the 15,172 that count.